**Q: What evidence justifies skipping a Claude model/effort combination as too expensive without ever running it on my eval?**

A measured projection, and nothing weaker. In a model × effort cost search, you estimate an unrun cell's cost by multiplying that tier's token prices by a token profile you actually measured, taken at the same effort level as the candidate. The cell is set aside only when that estimate fails to come in under the cost of the incumbent, your current passing configuration. Prior beliefs about token usage don't qualify as a basis when they stand alone. Even a properly pruned cell is merely deferred, so keep it on your list. If later measurements recalibrate the projections and it now looks cheaper than the incumbent, bring it back into the search.